After moving a garden-center stock agent's command execution onto the shop's own server, a contractor updates the project README with a list of what changed. One bullet claims that, with the tools now running in-house, the setup has become HIPAA eligible. The maintainer wants to know whether to merge it.

That bullet should come out. The agent runs on Claude Managed Agents (beta) with self-hosted workers, which are processes on your own machines that claim sessions and run their tool calls. Managed Agents is not eligible for HIPAA, and the ineligibility applies to all Managed Agents sub-features, self-hosted workers included. Where the tool calls run does not alter the status.

The contractor may have been thinking of zero data retention (ZDR), a separate status. Managed Agents is also not ZDR eligible, but there an exception exists for self-hosted Managed Agents under Legacy ZDR. The HIPAA status has no such exception.